Calendar work on a Fastmail account is handled by one tool named for calendars and five named for events. The first is `list_calendars`, and the event tools are `search_events`, `compose_event`, `create_event`, `rsvp_event` and `delete_event`. These six come with the Fastmail MCP server, which is offered in the Claude marketplace and gives AI clients access through the open MCP standard.